# Worked example: reading numeric codes from Zoom Client View events

Several events in the Zoom Meeting SDK Web Client View, the full-page meeting experience run through `ZoomMtg`, report numbers instead of words. The meanings below come from the Zoom plugin's `zoom-meeting-sdk-web-client-view` skill.

```javascript
ZoomMtg.inMeetingServiceListener('onMeetingStatus', (data) => {
  console.log('Status:', data.status);
});

ZoomMtg.inMeetingServiceListener('onNetworkQualityChange', (data) => {
  console.log('Network quality:', data);
});

ZoomMtg.inMeetingServiceListener('onUserLeave', (data) => {
  console.log('User left:', data);
});
```

**Status.** Suppose the log prints 1, then 2, then 4. For `onMeetingStatus`, 1 means connecting, 2 means connected and 4 means reconnecting. A value of 3 would mean disconnected.

**Network quality.** Next the log shows a `level` of 1. `onNetworkQualityChange` delivers `{level, userId, type: 'uplink'}` on a scale from 0 to 5. Levels 0–1 are bad, 2 is normal and 3–5 are good, so this user's reading is bad. Three sibling audio/video events add detail: `onAudioQos`, `onVideoQos`, and `onActiveSpeaker`, which passes an array of `{userId, userName}`.

**Departure.** Finally a user leaves with reason code 6, which is KICK_OUT_FROM_MEETING. The full list for `onUserLeave` is:

| Code | Reason |
|---|---|
| 0 | OTHER |
| 1 | HOST_ENDED_MEETING |
| 2 | SELF_LEAVE_FROM_IN_MEETING |
| 3 | SELF_LEAVE_FROM_WAITING_ROOM |
| 4 | SELF_LEAVE_FROM_WAITING_FOR_HOST_START |
| 5 | MEETING_TRANSFER |
| 6 | KICK_OUT_FROM_MEETING |
| 7 | KICK_OUT_FROM_WAITING_ROOM |
| 8 | LEAVE_FROM_DISCLAIMER |

Each event has its own scale. The number 2 means connected as a meeting status, normal as a network level, and SELF_LEAVE_FROM_IN_MEETING as a leave reason.